**Seeing all of a session's edits in VS Code, and other 2.1.334 changes**

A project in the Claude Code VS Code extension could hold 10,000 grouped sessions, up from 1,000, as of version 2.1.334 (December 1, 2026), with a notice when adding to a group would exceed the limit. The command formerly called "New Conversation" became "New Session". For looking over the files Claude edited in a session in a single diff tab, the release supplied two entry points: the changed-line count in the chat header and the "Review Session Changes" command.